Two colleagues at an events agency got opposite surprises. Lena wanted slides she could adjust right next to her chat with Claude and received a PowerPoint file. Tomás needed a PowerPoint file for a venue and got a deck inside Claude.

The kind Lena wants is a Claude Slides deck, which opens beside the conversation for editing. She should ask Claude: "Make this a Slides deck." If that doesn't work, she checks that she can start a deck under Artifacts > Make something new, with Artifacts found in the sidebar.

Tomás has two ways to get his file. He can ask for "a .pptx" by name, or he can open the deck Claude already built and use Download.